**Making an MCP server's version follow the git tag**

When a tag such as v1.0.0 triggers publication to the MCP Registry from GitHub Actions, the workflow can copy that number (1.0.0, without the `v`) into the server's `server.json`. Doing so is optional, and it is placed ahead of `./mcp-publisher publish`. The updated JSON is written to `server.tmp` and moved over the original. The registry is currently in preview. In the example workflow, the step is named "Set version in server.json" and runs:

```bash
VERSION=${GITHUB_REF#refs/tags/v}
jq --arg v "$VERSION" '.version = $v' server.json > server.tmp && mv server.tmp server.json
```